**How to preflight a Zoom Phone API and webhook service**

These steps draw on the Zoom Phone 5-Minute Preflight Runbook from the partner-built Zoom plugin in Anthropic's knowledge-work-plugins repository. They suit a backend that calls the Zoom Phone API and receives webhook events.

1. Check the app type. User and admin flows call for a General OAuth app.
2. Review the redirect URI and the allow list. Both need to be exact and current.
3. Add the Phone scopes that the service requires. After any scope change, install or re-authorize the app.
4. Keep OAuth secrets on the server side only.
5. Validate webhook signatures with the secret token.
6. If the product also uses Smart Embed, make its `postMessage` handling enforce a trusted origin. Steps 4 to 6 together are the runbook's three security controls.
7. Persist `call_id` for real-time events.
8. Persist `call_history_uuid` and `call_element_id` so that calls can be looked up after they end.
9. Keep idempotency logic in place for duplicate event deliveries, so that an event received twice is not acted on twice.

One failure pattern leads back to step 3. When OAuth works but API calls fail with 401 or 403, the runbook's decision tree identifies a scope mismatch or stale authorization as the cause. Confirm that the required Phone scopes are added and that the app was installed or re-authorized after the most recent scope change.